A pinned SDK or an older Claude Code install can leave a harness without deterministic limits on subagents, because older Claude Code versions lack them. Update both before running Claude Opus 5, a model that delegates to helper agents more readily than its predecessors. With current versions, a Claude Code or Claude Agent SDK harness can bound depth, concurrency and spend through these names:

```text
CLAUDE_CODE_MAX_SUBAGENT_SPAWN_DEPTH
CLAUDE_CODE_MAX_CONCURRENT_SUBAGENTS
max_budget_usd
maxBudgetUsd
```

The first two are environment variables. The third is an SDK option, and the fourth is its TypeScript spelling.